A macroeconomic research question can be sent through the available FXMacroData tools by a command built for routing such questions. The routing comes with provenance, the record of the origin of the information used. This command is part of FXMacroData, a plugin in the Claude marketplace that offers official economic data, and it is invoked as `/macro-research`.